GitLab provides AI assistance across the full SDLC (software development lifecycle), from planning through deployment, according to its Claude Marketplace listing. The listing gives three concrete capabilities under the line "Ship faster with quality." Teams can turn work items into merge requests in minutes, get inline code reviews at scale, and diagnose and fix failed pipelines.